**Helping Claude match tasks to a subagent**

Claude may keep handling tasks on its own even though your Claude Agent SDK application defines a subagent suited to them. To match a task to the right agent, Claude needs a clear statement of exactly when that agent applies. The place for that statement is the subagent's `description`, set for each entry in the `agents` option, as this TypeScript example shows.

```typescript
const options = {
  allowedTools: ["Read", "Grep", "Glob", "Agent"],
  agents: {
    "doc-reviewer": {
      description: "Use when asked to review documentation files",
      prompt: "You review documentation without modifying it.",
      tools: ["Read", "Grep"]
    }
  }
};
```